Two weeks after setup, a school administrator's tasks have moved on, and she wants to know how to keep Claude's picture of her work current. The `start` skill in Anthropic's productivity plugin names the commands for this. When everything was already initialized, Claude orients the user with this message:

```
Dashboard open. Your tasks and memory are both loaded.
- /productivity:update to sync tasks and check memory
- /productivity:update --comprehensive for a deep scan of all activity
```

The plain form, `/productivity:update`, syncs tasks and checks memory, meaning what Claude has stored about her people, projects and terms. Adding `--comprehensive` turns it into a deep scan of all activity. The skill's closing report repeats the pointer, telling the user to run `/productivity:update` to keep things current and to add `--comprehensive` for a deep scan.